Domino's India is a plugin listed in the Claude marketplace on claude.com. It is described there as a Domino's India ordering MCP, meaning a Model Context Protocol connection that gives Claude tools for working with the Domino's ordering service. With it, a user can discover, customise and order Domino's meals without leaving the conversation with Claude. The listing marks the plugin as India only, so it does not cover Domino's ordering in other countries.